Zero formula errors and proper recalculation are among the requirements that any Excel file from the dcf-model skill has to satisfy. Those requirements come from the `xlsx` skill, which dcf-model, the discounted cash flow valuation skill in Anthropic's anthropics/financial-services repository, uses whenever it works on a spreadsheet. Besides setting the standard, `xlsx` provides four things: formula construction rules, conventions for number formats, checking and validation of errors, and the `recalc.py` script that recalculates formulas automatically.